Priya took over as administrator of her company's Anthropic organization last week. Her predecessor left a spreadsheet of the outside token issuers set up for the organization, and she suspects it is out of date. She wants the current list from the Claude API itself.

The endpoint for this is List Federation Issuers, found among the beta organization endpoints of the Claude API. It is a GET request to `/v1/organizations/federation_issuers`, and it lists the federation issuers in your organization.

```
GET /v1/organizations/federation_issuers
```

Priya needs an OAuth access token with the `org:admin` scope, because Admin API keys are not accepted here. Archived issuers are excluded unless she adds `include_archived=true`, and results come 20 per page by default, so she follows `next_page` to see them all.